Cloud scheduled tasks in Claude Code are available on Pro, Max, Ultra, Team, and Enterprise plans, as a research preview. A task is a saved prompt, repositories, and connectors that run automatically in the cloud. Users create and manage tasks on the web at claude.ai/code/routines, or from the Claude Code CLI with this command:

```
/schedule
```

The web address carries the feature's earlier name, routines.